**The Founder's Job in the AI Era: The Argument of "Same job, new rules"**

Anthropic's guide "The Founder's Playbook: Building an AI-Native Startup" includes a chapter titled "Same job, new rules." Its thesis separates the founder's task from the route taken to finish it. The task, the chapter argues, is what it always was: find a real problem, build something that solves it, and scale that into a company that matters. The route is what AI has altered. The guide divides a startup's life into four stages, Idea, MVP (minimum viable product), Launch and Scale, and it claims that AI compresses quarters into weeks across all four.

Several specific changes are offered in support. Validation cycles that once ran for months now take afternoons, according to the guide. Building a working prototype no longer depends on recruiting a co-founder with the right stack; the guide says it takes a clear problem and a few focused sessions with a coding agent.

Later in a company's life, the guide describes two more shifts. Getting ready to launch stops being a scramble in the period just before release and becomes a continuous workstream. Once the company is scaling, the operational weight that used to push early hires into firefighting roles can increasingly be handed off to AI. The team then has attention to spend on judgment calls, which the guide says become the startup's moat, meaning its lasting advantage over competitors.

From these claims the chapter draws its conclusion about where constraint now sits: "The bottlenecks are no longer what you can build, but what you choose to build."